**Q: New to Claude Code mods. What do I actually have to do before `$.state` works?**

There are three steps for `$.state`, the reactive, session-long storage that redraws a mod's interface when a value changes:

1. Declare each value and its type in a type declaration file, for example `hello-tabs/types/index.d.ts`.
2. Point the plugin manifest, `.claude-plugin/plugin.json`, at that file with a `types` field, so `claude plugin validate` can check your code against it.
3. In your JavaScript module, define each value with `atom`, read it with `read` while drawing, and write it with `update` from a callback.

All three helpers come from `import { atom, read, update } from 'claude-code'`.